Kenji, a freelance market researcher, added a Claude plugin that includes a link to a company-data service. He assumed his Claude subscription covered the data, but when he went to connect, he was asked for a login he didn't have.

The link is a bundled connector: an MCP connector packaged inside the plugin that gives Claude access to an external tool or data source. The service at the other end is run by its provider, and that provider may require its own account or a paid plan. Adding the plugin doesn't remove that requirement.

Kenji opens the plugin from claude.ai/customize/plugins/yours, checks **Connectors** to see which service is involved, gets whatever account or plan the provider requires, and then connects it from the plugin's page until it shows **Connected**.